**No header to hunt for**

A Go developer adding sample inputs to a Claude tool, or letting code execution call it, might search for a beta header to send. There isn't one to add, and the `Beta`-prefixed types aren't needed either. The regular tool struct, `anthropic.ToolParam`, already carries both settings: `InputExamples` (`[]map[string]any`) and `AllowedCallers` (`[]string`). A tool with `AllowedCallers` does need `CodeExecutionTool20260120Param` declared beside it.

```go
{OfTool: &anthropic.ToolParam{
    Name:           "lookup_order",
    InputSchema:    anthropic.ToolInputSchemaParam{Properties: map[string]any{"order_id": map[string]any{"type": "string"}}, Required: []string{"order_id"}},
    InputExamples:  []map[string]any{{"order_id": "A-1001"}},
    AllowedCallers: []string{"code_execution_20260120"},
}}
```